**Why a signed-in user's request to Claude can be blocked**

Being authenticated isn't enough when a Claude Enterprise organization restricts access by network address. Anthropic checks where each authenticated request originates and compares that source IP address with the organization's approved list. If the address is missing from the list, access is denied. This check on every authenticated request is what IP allowlisting does when enabled, and it is an Enterprise-only feature.